**Two things CLI code needs from an MCP server**

A command-line application that lets Claude use tools from a Model Context Protocol (MCP) server has two needs. It must find out which tools the server offers so the list can go to Claude, and it must run a particular tool once Claude chooses one. Claude Academy's example project for Claude with Google Cloud's Vertex AI meets these needs with two functions on its custom Python MCP client class. Discovering the tools is handled by `list_tools`, and executing one is handled by `call_tool`.